**`sandbox.network.deniedDomains` and `allowManagedDomainsOnly` for WebSocket watches**

`sandbox.network.deniedDomains` and `allowManagedDomainsOnly` are two settings that limit which hosts a WebSocket watch from Claude Code's Monitor tool can reach. Claude Code denies any host listed in `sandbox.network.deniedDomains`. When `allowManagedDomainsOnly` is set in managed settings, it also denies any host outside the managed allowlist. Monitor is the tool Claude uses to watch things in the background.